**Q: Go SDK v2 for the Claude API: where do `Role` and `Content` go in a `MessageParam` literal?**

They are no longer fields of `MessageParam`. In v2 (API version `2026-10-21`) the struct is a union with one field per role: `OfUser` takes a `*UserMessageParam`, `OfAssistant` takes an `*AssistantMessageParam`, and `OfSystem` takes a `*SystemMessageParam`. `BetaMessageParam` follows the same pattern. Put `Content` inside the role's type and omit `Role`, since each type writes its own role when marshaled:

```go
// Before (v1)
anthropic.MessageParam{
	Role:    anthropic.MessageParamRoleAssistant,
	Content: blocks,
}

// After (v2)
anthropic.MessageParam{OfAssistant: &anthropic.AssistantMessageParam{
	Content: blocks,
}}
```